**I'm new to slash commands, and I'm poking around the research-agent demo in claude-agent-sdk-demos. When I type `/research` followed by a subject, how does my subject end up in the prompt?**

The command file uses a placeholder. In Anthropic's claude-agent-sdk-demos repository, `research-agent/.claude/commands/research.md` begins its prompt with this line:

```
Research the following topic thoroughly: $ARGUMENTS
```

`$ARGUMENTS` stands for the topic supplied with the command. If you enter `/research quantum computing`, then "quantum computing" is the topic that the placeholder represents. This line comes directly after the file's YAML frontmatter and before the Research Strategy heading, so the instruction to research your topic thoroughly is the first thing the prompt says.